Before opening his Etsy shop, Rafael lists everything a customer can choose about his wedding signs: size, colour, material, the couple's names and a photo. He doesn't know which of these belong in one listing or how each should be offered.

This question comes before any setup, and the plan-options skill addresses it. The skill belongs to the Variations & Personalization for Etsy plugin for Claude, and it plans how to set up product choices on Etsy. It sorts choices three ways: what should be a variation, what should be personalization and what should be a separate listing. Variations are options such as sizes, colours and styles, with a price and stock for each combination. Personalization means text, dropdown or photo upload fields for buyers.

The skill is used when a seller has many sizes, colours or custom choices, as Rafael does.